**Q: I'm curious about the mechanics. How does the Claude iPhone app actually connect to Messages, Calendar, Maps, and the rest? Is it some special back channel?**

There is no special channel. Claude's connection to your iOS apps works through the device's built-in sharing and permission systems, which are the same secure methods you use with any iPhone app. Drafted messages and emails reach your apps through the sharing system, while features that need data, such as reading your calendar or getting your location, go through permissions that you approve. The integration is supported on all Claude plans, with two exceptions: Team and Enterprise members can't access the location tool at this time, and health features are a US-only beta for Pro, Max, and Ultra plans.